Writing downloaded files from a Claude Managed Agents session (beta) to local storage raises the question of what to call them. The name attached to each file came from whoever uploaded it or from the agent. For that reason, Go code using the Anthropic Go SDK builds the path from `session_files`, the session ID and, as the last element, `f.ID` rather than `f.Filename`.

```go
outDir := filepath.Join("session_files", session.ID)
if err := os.MkdirAll(outDir, 0o755); err != nil {
    panic(err)
}
path := filepath.Join(outDir, f.ID) // f: listed file; data: its bytes
if err := os.WriteFile(path, data, 0o644); err != nil {
    panic(err)
}
```